Step 1: Baseline, in Anthropic's single agent loop kit (GitHub repository anthropics/single-agent-loop-kit), scores a multi-agent system as it is today so that later changes have something to beat. The step closes with a check-in to the person Claude is working with. That check-in follows the layout defined in the skill's `SKILL.md` and has three parts: Found, which reports the baseline results and the eval's gaps; Recommend, which proposes what to do next; and Need, which asks the person a single question.